**`batches.cancel` in the Claude API Rust SDK**

`batches.cancel` cancels a batch that was submitted to the Claude Message Batches API. The Rust method takes a reference to the batch's ID, the `id` field on the value returned when the batch was created, and it is awaited. Here `batches` is the handle returned by `client.messages().batches()`.

```rust
let batches = client.messages().batches();
batches.cancel(&batch.id).await?;
```